Not everything that Claude Platform offers is in the standard API yet. New model capabilities and experimental features can be reached before they get there, and the agent toolset of Claude Managed Agents, with built-in tools like `bash` and `edit`, is one beta example. The mechanism for this early access is the beta header, which for that toolset is `managed-agents-2026-04-01`.